`run_session_store_conformance` is the conformance harness shipped with the Claude Agent SDK for Python in `claude_agent_sdk.testing`. It asserts that a `SessionStore` adapter (a transcript storage backend), whether copied from the reference examples or newly written, satisfies the protocol's behavioral contracts. You await it in an async test and pass a callable that builds the store:

```python
import pytest
from claude_agent_sdk.testing import run_session_store_conformance

@pytest.mark.anyio
async def test_my_store_conformance():
    await run_session_store_conformance(lambda: MyStore(...))
```

A pass proves correctness, not resilience. Load-test the adapter at your expected throughput before production.